# Test plan: two Python wrappers around Claude Tag Bundle calls

An internal admin library wraps two calls from the Claude Tag API, which is in beta and limited to Claude Enterprise organizations. Both make changes, so the Enterprise Admin API key in `ANTHROPIC_API_KEY` needs the `write:claude_tag` scope. A Bundle (ID prefix `capp_`) is a named set of access with optional instructions for Claude. A Bundle target (`btgt_`) is one attachment of it to a Slack channel or workspace.

```python
import anthropic

client = anthropic.Anthropic()
bundles = client.beta.organization.claude_tag.bundles

def set_instructions(bundle_id, text):
    return bundles.update(bundle_id, instructions=text)

def detach(target_id, bundle_id):
    return bundles.targets.delete(target_id, bundle_id=bundle_id)
```

**Cases for `set_instructions`**

- *Replacement.* The Bundle ID goes first and the text goes in the `instructions` keyword. What is sent replaces the existing instructions, so a second call overwrites the first and does not append to it.
- *Clearing.* Passing `""` clears the instructions. The wrapper must not discard an empty string as a missing value.
- *Fixtures.* Sample text has to follow the rules for Bundle instructions.
- *End-to-end check.* Start a fresh session after the update. Sessions running beforehand never see the new text.

**Cases for `detach`**

- *Argument order.* The target ID is positional, and the Bundle ID is the `bundle_id` keyword.
- *Response shape.* A stub should mirror the real confirmation, where `id` repeats `bundle_target_id`:

```json
{
  "type": "bundle_target_deleted",
  "bundle_target_id": "btgt_011CZkZpBv9yQd6wKhAr8MnU1CZkZwPd5fSj8tMxUr3ZcH",
  "id": "btgt_011CZkZpBv9yQd6wKhAr8MnU1CZkZwPd5fSj8tMxUr3ZcH"
}
```

- *Scope.* Assert that one attachment is gone. Do not assert that Claude lost the access, because any other attachment still provides it.